All Claude Code users could start using automated security reviews as of August 6, 2025, the date of Anthropic's announcement. That availability covered both features released that day. The first was the terminal command `/security-review`, and the second was the security review GitHub action, which analyzes pull requests when they are opened.